**Q: I was halfway through renewing certificates on our Claude Enterprise MCP tunnel when I found that one of its credentials had leaked. It's only a research preview tunnel, so can I finish the renewal first?**

No. Stop the renewal and respond to the leak first. For MCP tunnels in Claude Enterprise, a leaked tunnel credential, such as a connect token, takes priority over all other maintenance.

The tunnel's preview status doesn't change that order. A research preview tunnel in claude.ai normally calls for reading the "Upgrading from research preview" guide before expiry and renewal work, but the leak response comes before that step too. Once you have handled the leak, go back to the upgrade guide and the renewal tasks.